A product team at a bicycle manufacturer writes specs in Claude Docs, but its suppliers open only Word files, so an intern copies text across by hand. The team's developer also wants the related Claude chats pulled into the project archive, including those from the unified Claude experience.

Two Compliance API additions from October 8, 2026 address this, and both were released in beta. First, the API could download Claude Docs documents as Word files, which removes the copying. Second, its chat endpoints began returning chats from the unified Claude experience in addition to the chats they already returned. The chat addition applied to Claude Enterprise organizations and worked with an existing Compliance Access Key, so the developer's archive job needs no new key for it.